**Recommended and Legacy Patterns in the Stripe Plugin for Claude**

Part of the Stripe plugin's job is to tell current Stripe practice apart from older practice. The plugin, offered for Claude, helps developers stay away from deprecated APIs and keep to Stripe's recommended patterns. Its best-practices guidance extends to checkout flows, subscriptions, webhooks and Connect platforms.

| Treatment by the plugin | What it applies to |
|---|---|
| Steers developers toward | Stripe-hosted checkout and the Payment Element |
| Offers guidance on, as modern Stripe APIs | CheckoutSessions, PaymentIntents and the Billing APIs, among others |
| Warns against, as a legacy pattern | the Charges API, given as one example |

CheckoutSessions has a particular place on the recommended side. The plugin's listing says that a user who asks Claude about Stripe best practices while implementing payment flows is guided with Stripe's recommended CheckoutSessions API and modern payment methods. The Charges API sits on the other side, as the named example of the legacy patterns that draw a warning.

Guidance on modern APIs is one of three key features of the Stripe plugin. The other two are error explanations, which include code examples in the programming language that the user works in, and references to test cards, which are arranged according to scenario.